A drone-mapping startup tracks its backlog in Linear, and an engineer has begun hand-coding wrappers so that an agent can update issues there.

For third-party services such as GitHub, Linear or Slack, the suggested connection in Claude Managed Agents is an MCP server. Each MCP server implies a credential, which is worth noting at design time: Linear MCP needs a Linear API token at kickoff.

The credential is collected later, at session setup. The engineer uses an existing vault or creates one with `vaults.create()`, then calls `vaults.credentials.create()` for each declared MCP server.

Networking needs attention too. Under `limited` networking, the environment needs `allow_mcp_servers: true`, or every MCP server domain in `allowed_hosts`. Otherwise session creation fails with a 400 naming the blocked hosts. The `mcp_toolset` permission policy stays at its default, `always_ask`.